**Design note: realistic, varied and extractable test values**

Synthetic inputs for a prompt template need to resemble real ones, differ from each other, and be easy to pull out of a reply. The Claude Cookbook's Python notebook on synthetic test data addresses each need with an instruction in its meta-prompt, the text that wraps a user's template and asks Claude to fill its `{{variables}}`.

*Realism.* For every variable, Claude is asked to note who will be responsible for supplying the value "in prod". Three possibilities are offered as questions: written by a human end user, downloaded from a website, or extracted from a database. The instruction adds length, format and tone to semantic content as things to think about. In a support-bot template, this means considering the policy FAQ in `{{DOCUMENTS}}` and the customer's message in `{{QUESTION}}` separately.

*Variety.* This instruction appears only when the user supplies example test cases. The examples are there to convey the statistical distribution they come from. Claude's new case should belong to that distribution and still be different enough from the examples to give additional signal. The meta-prompt calls this "A tricky balancing act".

*Extractability.* The test case has to be output as a `<variables>` block in which each variable has its own tagged block with the full value inside. Code can then locate a value by tag name, where `result` is Claude's reply text and `var` is a variable name:

```python
var_match = re.search(f"<{var}>(.*?)</{var}>", result[result.index("<variables>") :], re.DOTALL)
```

The slice starts the search at the first `<variables>` tag, and `var_match.group(1).strip()` yields the value.